**Where in the Claude Console do I see which workspace keeps data for 30 days?**

An organization admin can see it on the Data retention page, at platform.claude.com/data-controls/retention. When a dropdown menu appears at the top of the page, use it to select each workspace in turn.

If you split end customers by eligibility for zero data retention (ZDR), confirm two things before moving eligible traffic. The workspace for ineligible end customers should have standard (30-day) data retention. The workspace for eligible end customers should not.

Look carefully, since a wrong setting produces no error. Should the eligible workspace turn out to have standard retention, contact your Anthropic account team. This check applies on the Claude API, Claude Platform on AWS, and Claude Models on Google Cloud (Anthropic managed).